AI Fluency for Scientists (beta), a course on Claude Academy, has learners build three things. One is a workspace where Claude already knows their research, so they can stop explaining it. Another is an agent that finds the new papers in their field and reports to them every week. The last is a five-task benchmark that shows whether a new model is better at their own work.